Owen owns the notifications service at his company. Bugs, stack traces, and review requests arrive for it every week, and he keeps re-explaining the same time-zone trap that bit an earlier fix.

An area that you keep feeding like this suits Claude Code Projects, a public beta on Pro, Max, Ultra, Team, and Enterprise plans. A project is one ongoing conversation where Claude coordinates related work through threads, the separate sessions that each handle a task.

Owen pastes each bug, trace, or review request into the conversation as it reaches him. After the fix that exposes the time-zone trap, he tells Claude to remember it. The pitfall is then in project memory for the next fix, so he doesn't have to describe it again.